`creator_subject` and `creator_issuer`, the two `inference.headers` sources that describe a session's creator on a self-hosted Claude Managed Agents server, exist for metering at your own model gateway. They aren't meant for granting access. The server leaves them out of calls that go to an inference provider's own hostname. A subject can be an email address, so configure the model gateway to remove both headers before it forwards a call.